To spot outdated logo files, a developer at a sign-making shop wants to compute a checksum of each upload as it passes through conversations with Claude. The requests reaching his service describe the files but give him nothing to hash.

His service is an AI security server for Inference hooks (Claude Enterprise organizations only), and it is reading prompt frames, the requests sent before inference starts. A prompt frame never carries raw file bytes. An `attachment` block holds only `file_name`, `media_type`, `size_bytes`, and `text` when text is available. A `tool_result` block replaces binary parts such as images with placeholder markers.

The file frame is the only frame that can hold a file's bytes. It has the top-level `type` `"file"` and is sent for a file that a file check covers, before the file is stored, in organizations that have **Check files** on. Work on bytes belongs in the handler for that frame.